**Which credentials can create or delete a telemetry destination on Claude Platform? I'm setting up an automated pipeline.**

For a pipeline, look at a service account's `org:admin` token. On December 9, 2026, API keys from the Claude Console, Admin API keys included, were limited to viewing and testing telemetry destinations, which are the places the platform exports telemetry to.

Adding, changing, disabling, or deleting a destination requires one of three routes:

- the Claude Console
- signing in to the `ant` CLI as an admin
- a service account's `org:admin` token

When you use a sign-in or a token, leave the `ANTHROPIC_API_KEY` environment variable unset, so check whether your pipeline sets it by default.